# Which credential goes with which platform for Managed Agents Stream Events?

The beta Stream Events endpoint of Claude Managed Agents, `GET /v1/sessions/{session_id}/events/stream`, sends a session's events as server-sent events. Its curl examples cover the Claude API, Claude Platform on AWS and Google Cloud (Anthropic managed), and each one authenticates in its own way. Pick the entry that matches where the session is reached.

**Calling the Claude API directly.** Pass the API key as a bearer token:

```bash
-H "Authorization: Bearer $ANTHROPIC_API_KEY"
```

**Calling through Claude Platform on AWS.** Sign the request with AWS SigV4, the AWS request-signing scheme, instead of sending a bearer API key. The example uses these three curl arguments:

```bash
--aws-sigv4 "aws:amz:$AWS_REGION:aws-external-anthropic" \
--user "$AWS_ACCESS_KEY_ID:$AWS_SECRET_ACCESS_KEY" \
-H "x-amz-security-token: $AWS_SESSION_TOKEN"
```

**Calling through Google Cloud (Anthropic managed).** Use the `Authorization` header again, but fill it with a Google Cloud access token printed by `gcloud`:

```bash
-H "Authorization: Bearer $(gcloud auth application-default print-access-token)"
```

The Claude API and Google Cloud requests look alike because both use the bearer form, yet the token differs: an API key in the first and a Google Cloud access token in the second. The AWS example is the only one of the three with no bearer token.

The choice of platform does not affect the version and beta headers. All three example requests send `anthropic-version: 2026-10-21` and `anthropic-beta: managed-agents-2026-04-01`. The URL does differ by platform, so a move between platforms changes the address as well as the credential.